# How to forecast charges for a monthly Claude Team plan

1. **Look up your price.** Visit claude.ai/upgrade for current pricing where you are, since prices, currency and the treatment of tax differ between regions. The numbers below come from Anthropic's example for US customers and exclude taxes. Prices and plans are subject to change at Anthropic's discretion.

2. **Count the seats on the first day of the cycle.** With monthly billing, the charge at the start of each billing cycle is based on the number of seats on the plan at that time. A plan with 10 Standard seats and a cycle starting January 1 owes $25 × 10 seats = $250 on January 1.

3. **Add prorated charges for planned changes.** A prorated charge covers only the days remaining in the cycle. Suppose you upgrade five of those Standard seats to Premium seats on January 15. January has 31 days and the example counts 16 remaining, so the cost is ($100 × 5 seats × 16 days) ÷ 31 days = $258.06. Schedule it for January 15, because that is when the payment method is charged for January's upgrades.

4. **Subtract nothing for mid-cycle departures.** If members are removed in the middle of a cycle, their seats open up for other team members, with no immediate credit or refund.

5. **Check the Billing page and allow for tax.** The "Projected total" on your organization's Billing page is a pre-tax figure, so applicable taxes need their own line in your forecast.

For the January in this example, the two seat charges total $508.06 before taxes.